**Planning a Cloud Storage bucket for each of our workspaces. Anything to check first?**

*We have lots of workspaces and want to enable EFS on them with one Google Cloud Storage bucket apiece.*

Yes: talk to your Anthropic account team before you build anything. For Google Cloud Storage, Anthropic limits the number of buckets and workspaces, so a one-to-one layout needs that conversation first.

The pattern itself is supported. Under Enterprise Frontier Safeguards (EFS, in beta), workspaces on Claude Platform and on Claude Platform on AWS can each use their own customer-owned bucket, and you select the bucket for each workspace in the Claude Console.